**Entries in `files`**

`files` is a list in `files.json`, the index of an Artifact version ZIP archive from the Claude Compliance API, with one entry for each file under `files/`. An entry has `original_path` (the path in the version), `exported_as` (the path in the archive), `sha256` (lowercase hex), `size_bytes` (before compression) and `mime_type`. The `exported_as` value is the top-level folder, then `files/`, then `original_path`. A name that could not be saved or opened safely on every operating system is changed, so use `exported_as`, not `original_path`, to find a file in the archive.